# Incident review: a linked customer with no connection ID on file

**Feature:** Linked billing, part of Claude Platform OAuth (beta). A customer approves our OAuth app, and our back end then trades a short-lived authorization code at `auth.claude.com` for a connection ID and OAuth tokens.

**What happened.** One code exchange hit our HTTP timeout. The handler resent the same code and received `invalid_grant`, and our settings page told the customer that linking had failed.

**Was the retry a mistake?** No. A code can be redeemed only once, yet resending it after a timeout does no harm. Had the first request been lost on the way, the second would have succeeded, provided that it came within the code's 5 minutes. Here the first request had arrived, so the retry was rejected and altered nothing.

**How we found the real state.** In the Claude Console, the app's **Overview** tab showed the customer under **Linked customers** with a connection ID. A colleague with the Admin role confirmed that the User profiles page marked the profile **Linked**. Members in other roles can't see that status.

**Recovery.** The connection existed, but its ID and tokens had been in the response that we never received. We had requested `billing:attribution` alone, so we sent the customer to approve again with that same scope. The new exchange gave us the same connection ID and a new access token. If we had also requested `offline_access`, we would have had to unlink the customer and have them link again.

**Follow-ups.**

1. After `invalid_grant` on a post-timeout retry, check whether the customer is linked before reporting an outcome.
2. Change the success banner from "Billing active" to "Linked". An organization can finish linking before Anthropic can bill it, for instance when it hasn't set up billing yet.